An administrator on an Enterprise plan knows the marketing team has been building decks with Claude for PowerPoint for weeks. Yet when he searches the Enterprise audit logs, none of that activity shows up, and he suspects a broken configuration.

Nothing is broken. Claude for PowerPoint activity is not included in Enterprise audit logs. Those logs and the Compliance API are separate features, and the second one is where he should look. For Enterprise organizations that have the Compliance API enabled, Claude for PowerPoint sessions are included in it. The coverage needs no additional setup, and the Compliance Access Keys his organization already uses apply to these sessions as well. His first check is therefore whether the organization has the Compliance API enabled, since the coverage depends on that condition.